**Q: Since I found Meko in the Claude marketplace, I take it that it only works with Claude?**

No, it isn't limited to Claude. Meko, a cloud platform for shared agent context, is accessed through a remote MCP (Model Context Protocol) endpoint, and its listing says any MCP-capable agent can use it. The listing names Claude, Cursor and Codex, along with other AI chat apps that have MCP. The condition is MCP support in the agent or app. Meko also lets users switch between LLMs and IDEs and pick up where they left off.